Marcus maintains the website of a language school. A trend line of visitor behavior in Microsoft Clarity bent sharply on one date, and his director assumes that the new page layout caused it. Marcus remembers that the tracking setup was edited that same week.

For a case like this, the Clarity Insights Skills - Automations.app plugin on the Claude marketplace includes `clarity-consent-coverage-discontinuity`. The skill identifies whether a change in Clarity aggregate behavior trends plausibly reflects a discontinuity, that is, a break in consent, masking, tracking or retention, rather than a change in user experience (UX). Its finding concerns what is plausible. The skill also prescribes privacy-preserving measurement. Marcus can use it to weigh the tracking edit against the layout change before the director blames the design.